**`claude_code_routines_enabled`**

In the Claude Compliance API's effective organization settings, this boolean matches the admin setting "Scheduled tasks". It reports whether members can create scheduled and webhook-triggered tasks that run Claude Code in the cloud. The setting reaches beyond Claude Code: turning it off also turns off Cowork's scheduled tasks in the cloud. Claude Tag's scheduled tasks can still run when it is off. The value comes from GET `/v1/compliance/organizations/{organization_id}/settings`.